**Shape of the `system.message` event**

A `system.message` event, which supplies system-level context to a Claude Managed Agents (beta) session, is an object with a `type` and a `content` list:

```json
{"type": "system.message", "content": [{"type": "text", "text": "..."}]}
```

Each entry in the list is a text item with `"type": "text"` and its own `text` string. The list accepts 1–1,000 such items. In the C# and Go SDKs the field is written `Content`. The agent's primary model has to support the event for the API to accept it.